**Q: I'm tidying up a variant manifest before it goes to the trade study in claude-for-manufacturing. The rows that failed to regenerate are just noise, so I can delete them, right?**

Leave them in. The claude-for-manufacturing plugin's variant manifest contract, which defines the table of design variants passed from `design-space-explore` to `trade-study-report`, says a failed variant is never dropped from the manifest. Once the row is gone, nothing distinguishes that variant from one nobody ever considered. The trade study would then report a design space narrower than the one actually explored. A row with `status: regeneration_failed` and its `status_detail` is the record that this combination of parameters was attempted and that the model could not rebuild with it.